**Q: My read of `block_not_removed` in Anthropic's connector API is that the approval went through and only the block got left behind. Is that correct?**

That reading is correct. In Anthropic's beta Connector Request Blocks API, `block_not_removed` means the connector was enabled and the Connector Request was approved, but its Connector Request Block, the record that blocks a directory connector for the organization, could not be removed. The error has HTTP status 503, and its `details` field is a `BetaBlockNotRemovedErrorDetails` object with `error_code: "block_not_removed"`.

There are two ways to finish. You can repeat the request, or you can delete the block yourself using the connector's `directory_connector_id`:

```
DELETE /v1/organizations/connector_request_blocks/{directory_connector_id}
```